Arjun wants the notes Claude Code writes for itself kept in a folder he browses daily, not buried under `~/.claude/projects/`.

The `autoMemoryDirectory` setting relocates auto memory:

```json
{
  "autoMemoryDirectory": "~/my-custom-memory-dir"
}
```

The value has to be an absolute path or begin with `~/`. Claude Code reads it from `settings.json` at any scope: user, project, local, policy, or `--settings`.

Two conditions apply to repository files. In a project's `.claude/settings.json` or `.claude/settings.local.json`, the setting is honored under the same workspace trust rule that governs hooks in settings files. And while `permissions.blockReadsOutsideWorkingDirectories` is on, Claude Code won't load auto memory from a directory picked by a repository-supplied settings file, regardless of where that directory is located.